**Q: I'm trying to understand what goes in `approval_threshold` in the corporate-legal closing-checklist handoff. Is there a worked example?**

The schema includes one. In the closing-checklist skill of Anthropic's corporate-legal plugin (claude-for-legal repository), the handoff schema, which carries pre-closing actions from upstream skills onto the checklist, illustrates the field with a 75% disinterested stockholder vote for §280G cleansing. The companion field `statutory_or_charter_source` cites IRC §280G(b)(5)(B) as its example statute, alongside a sample charter reference:

```yaml
  # Corporate action fields
  approval_body: "[Shareholders | Board | Committee | Regulator]"
  approval_threshold: "[e.g., 75% disinterested stockholder vote for §280G cleansing]"
  statutory_or_charter_source: "[e.g., IRC §280G(b)(5)(B); Charter Art. IV §2]"
```

Both values are placeholders marked "e.g.", showing the kind of entry each field takes.